An empty or short page from List User Profiles does not always mean you have reached the end. The Claude API looks at a bounded number of profiles in each request to this beta endpoint, `GET /v1/user_profiles`, so a response may return zero matches, or fewer than `limit`, together with a non-null `next_page` cursor. This happens when the `enforcement_status[]` query parameter is in use. A loop over filtered results should stop on a null `next_page`, never on the size of `data`.